Years of invoices at a plumbing-supply wholesaler are reconciled by a Claude script that runs under an older no-retention arrangement. Harder reconciliations call for a stronger model, and the developer finds that the arrangement restricts what he can use.

That arrangement is Legacy Zero Data Retention (Legacy ZDR). It gives limited model and capability access and has no automated safety monitoring. Enterprise Frontier Safeguards (EFS), in beta for eligible organizations, is also ZDR but works differently. It gives access to Claude's most capable models, such as Claude Fable 5.2, and automated safety monitoring run by Anthropic checks the traffic.

EFS fits when the wholesaler wants those models and needs Sealed Safety Data (encrypted prompts, responses, and model reasoning) kept in its own cloud account. Moving means providing a bucket and having the wholesaler's own team review the cases that monitoring flags.